Google Drive in the Claude marketplace connects a user's Drive to Claude and provides eleven tools. Their names are `copy_file`, `create_file`, `download_file_content`, `get_file_metadata`, `get_file_permissions`, `list_recent_files`, `read_file_content`, `search_files`, `share_file`, `trash_file` and `update_file`. The listing, at claude.com/marketplace/plugins/google-drive, presents these tool names in alphabetical order, from `copy_file` through `update_file`.